**Decision guide: choosing an effort level for a Claude computer use agent**

These recommendations come from Anthropic's May 13, 2026 article "Best practices for computer and browser use with Claude" and rest on its internal testing. Effort is the setting that controls how much Claude thinks before acting. Find the description that fits your workload, then read the advice for your model.

**No special constraint applies.** On Claude Opus 4.7, Anthropic's default was high, enough to plan complex multi-step interactions without significantly raising token usage. On Claude 4.6 models the default was medium, described as the best accuracy-to-cost ratio.

**Throughput or cost matters most.** The recommendation was low for both. For Opus 4.7, the stated reason was lower token usage with quality falling between Claude Opus 4.6's high and max settings.

**The workflow is simple and latency is the top priority.** This covers short, predictable tasks where the UI is consistent and the workflow is known. In its Opus 4.7 recommendations, Anthropic suggested trying Claude Sonnet 4.6 instead. For 4.6 models, it recommended disabling thinking.

**The task is hard and must succeed on the first attempt.** Max was recommended for highly challenging one-shot tasks on Opus 4.7, and high for complex one-shot tasks on 4.6 models. If a system built on a 4.6 model supports retries, medium may reach the same eventual success rate as high.

**You are considering max on a 4.6 model.** Anthropic did not recommend it for computer use. Testing showed no accuracy benefit over high and a further rise in output token cost. UI work is mainly perceptual rather than deeply logical, Anthropic reasoned, so the added budget sits unused or causes overthinking. It cautioned that the advice will change as models evolve.